**Hit my usage limit with a goal running and now it says `Goal paused`. Lost?**

No, the goal is still set. In an interactive session on Claude Code v2.1.269 or later, an active `/goal`, meaning the completion condition Claude is working toward, pauses after a failure that retrying would only repeat. A claude.ai usage limit falls in that group, as do an API rate limit and a hook that ended the turn. The notice starts with `Goal paused` and names the cause.

If your session is waiting to continue automatically when the usage limit resets, Claude goes back to working on the goal at that point. Otherwise Claude Code waits for you, and sending a message starts the next turn.